Writing a maintenance runbook for a solar installer's quote-drafting agent, a developer has reached the line "take the server down without losing anything" and needs the actual procedure.

The agent uses Claude Managed Agents (beta) with a self-hosted worker, the process on the company's server that claims sessions and executes their tool calls. A clean stop has two steps, in this order:

1. Confirm that SIGTERM and SIGINT cancel the worker. The `ant` CLI handles both itself. An SDK `EnvironmentWorker` needs your code to cancel it, from a signal handler, or from the server's shutdown hook if it lives inside a webhook server.
2. Send SIGTERM and hold off any hard kill. The worker needs time to end an in-flight tool call and to upload changed files to a memory store.

The wait matters because a killed process runs no teardown, and memory edits that had not synced are lost.